The code of conduct in the Claude Cookbooks issue guidelines reads: "We expect all contributors to be respectful and constructive." It adds a warning that issues which are spam, off-topic, or in violation of community standards may be closed without response. The rule closes the `.github/ISSUE_GUIDELINES.md` file in the anthropics/claude-cookbooks repository on GitHub.